**Q: Any real numbers on what an automated `hillclimb` search saves?**

Yes. Anthropic's first search with the Claude API skill's `hillclimb` command, run on the tau2-bench retail benchmark with prompt caching on, cut cost per task by 61%. It began at Claude Opus 5 with default effort ($0.142 USD a task, 76.0% passed) and ended at Claude Sonnet 5 with `low` effort plus one cost-neutral prompt edit ($0.055 USD, 74.3%). The final pass rate stayed within a 2-point band set before the search, though only by 0.14 of a task. Those per-task costs include the simulated user's tokens. Counting the agent's tokens alone, 10,000 conversations a month goes from about $1,350 USD to $470 USD.